`GET /v1/organizations/analytics/connectors` is the Claude API's Get Connector Usage endpoint, part of the beta organization analytics API. It reports usage metrics for each connector in an organization, either for one UTC day (`date`) or for a date range (`starting_date`). Rows come back sorted by connector name unless another sort is requested, and long result sets are paged with a cursor. The endpoint is available to organizations on a Claude Enterprise plan and needs an API key with the `read:analytics` scope.

```
GET /v1/organizations/analytics/connectors?date=2026-03-02
```